A film festival lets Claude rewrite the master screening schedule and draft the printed program. One wrong venue overwrites good data, and sloppy program text goes to the printer. So far the developer's safeguard is the sentence "be careful".

An Agent Skill, meaning instructions and scripts packaged for Claude, should carry two stronger guards: validation or verification steps for critical operations, and feedback loops for quality-critical tasks.

For the overwrite, the plan-validate-execute pattern fits. Claude writes its intended edits to `changes.json`, a script validates that file, and only then are the edits applied and verified. The original stays untouched while Claude iterates on the plan. For the program text, the developer adds a loop in which a check reports problems and Claude revises the draft. Verbose, specific error messages, such as one naming the unknown venue and listing the available ones, help Claude fix issues.